Onboarding a new client and carrying out a periodic refresh are the two occasions named for one component of the KYC Screener plugin for Claude. On either occasion, the onboarding document packet is parsed, the firm's know-your-customer and anti-money-laundering (KYC/AML) rules engine is run, screening is done against sanctions and politically exposed person (PEP) lists, and gaps are flagged for escalation. The component that carries out this work is named `kyc-screener`.